**Protection for Slack channels that are still in use**

To guard channels that people are using, a removal request to the beta, Claude Enterprise-only Claude Tag API is usually turned down if Claude is still on there. With a restricted compliance configuration, zero data retention being one, the removal goes through regardless, and the on/off setting is unchangeable. Everyone else should find the channel's ID, which starts with `slch_`, and turn Claude off first. That means giving `false` to the setting named `enabled`, written `Enabled` in Go and C#.